`KeyError: 'ref'` shows up in a theater seat-picker's logs whenever Claude chooses a spot on the seating map, although clicks on ordinary links work. The app's Python click code assumes one input shape.

Claude's browser use tool (`browser_toolset_20260801`) works through both page structure and screenshots, so a `left_click` call's `target` comes in two kinds. One is an element reference obtained earlier from the `read_page` or `find` member tools: `type` is `"ref"` and the reference, such as `ref_2`, is in `ref`. The other is a viewport coordinate, supplied as `x` and `y`. The handler checks `type` first:

```python
def click(target):
    if target["type"] == "ref":
        return f"clicked {target['ref']}"
    return f"clicked at ({target['x']}, {target['y']})"
```

This stub only returns text. In the real app, each branch first performs the click through the app's own browser automation.